Enterprise Frontier Safeguards (EFS), a beta feature on Claude Platform, accepts a customer-managed encryption key (CMEK) even though EFS is zero data retention (ZDR). The key has something to protect: an EFS workspace produces Sealed Safety Data, which is written to storage you own. Anthropic encrypts that Sealed Safety Data under your key first, and then writes it to your bucket.